**When an allow rule matches but the Bash command is still denied**

An allow rule that matches a shell command stopped being enough to let it run in one case. If the command uses rare syntax like `{{json .State}}`, the session is outside auto mode, and it runs in an SDK app or the GitHub Action, the command is either denied or passed to `canUseTool`. This behavior of the Bash tool arrived with Claude Code 2.1.359 on January 5, 2027.